**Projects and skills are basically the same thing for saving tokens on Claude Enterprise, aren't they?**

They overlap, with one difference that matters for consumption. Both let you reuse context without re-sharing it. A Project keeps its instructions and files in place for everyone it is shared with. That context, however, is present in each conversation inside the project. A skill works on demand and loads only when a task calls for it. So in Claude Enterprise, a Project's instructions and files come along with every project conversation, while a skill stays out of tasks that don't need it.